An inventory script for Claude Tag might report which Bundle each credential belongs to, whether it is read-only, and when it was added and last changed. A credential in a response answers each point. The Bundle's ID is in `bundle_id`, the boolean is `read_only`, and the two RFC 3339 timestamps are `created_at` and `updated_at`. The credential's own ID, prefixed `apc_`, is in `id`, and `type` always reads `bundle_credential`. The script would call the beta Claude Tag API, which requires a Claude Enterprise organization.